Five model families can power an agent that answers messages mid-tool-call on Claude Models on Google Cloud (Anthropic managed) or the Claude API. Claude Haiku has one entry, 5.5. Claude Sonnet has three: 5, 5.5, and 5.6. Claude Opus has four: 4.8, 5, 5.5, and 5.6. Claude Fable and Claude Mythos have three apiece, each in versions 5, 5.1, and 5.2. Together these are the 14 models for async tools, a beta feature of Claude Managed Agents.